**An onboarding checkbox that never ticks**

New hires at a property management company see a checklist item, "Use one connected tool in Cowork." The developer ticks it when `distinct_connectors_used_count` in Claude Enterprise Analytics API user activity is above zero. In early December 2026, several people complain that the box stays empty, although their records show connector calls.

Their sessions ran in the cloud, in Anthropic-managed environments instead of on their machines. For dates before December 14, 2026, `distinct_connectors_used_count` leaves out most connector use in such sessions, in both `cowork_metrics` and `chat_cowork_unified_metrics.sessions`. One user can therefore have calls and zero distinct connectors on the same day.

Those dates are not restated, so a zero from that period should not block the checkbox. The count can climb on December 14 with unchanged behavior, and totals from before and after should not be compared.